**Two Kinds of Building at Pendo: A Comparison**

Zain Lakhani, Chief AI Officer of the product analytics company Pendo, described two ways the company has built with Claude in Anthropic's customer Q&A. One concerns the origin of Novus, Pendo's product for detecting and fixing usability issues in customer applications. The other concerns how Pendo's employees work.

| | Start of Novus | Internal use |
|---|---|---|
| Who builds | Lakhani and Pendo's CEO | All engineers, and employees well beyond engineering |
| Tool named | The Agent SDK | Claude Code |
| What Lakhani reported | The two of them alone were able to ship production software | Everyone can code inside Claude Code through a virtual desktop that Pendo set up |

The first case is about a team of two. Novus, by Lakhani's account, began with only him and the CEO building together, and that pair reached production software using the Agent SDK.

The second case is about breadth. Claude Code is used by every Pendo engineer, he said, and the virtual desktop opens coding in it to the rest of the company.

Lakhani also commented on what this has meant for staff. He called the pace of progress among Pendo's strongest adopters "stunning" and said it makes the company's people feel powerful, since a full dev team isn't needed to build something useful. His summary was: "Build like an engineer. Think like a team of ten."